A logistics company is porting one assistant setup across services written in Go, C#, Ruby, Java and PHP. Field names copied from a Python snippet do not match what the other libraries expect.

In Claude Managed Agents (beta), the fields of an agent, the reusable configuration behind sessions, are spelled differently by SDK. C# and Go capitalize them: `Name`, `Model`, `System`, `Tools`, `Skills`, `Multiagent`, `Description` and `Metadata`. Ruby writes `system` as `system_`, with a trailing underscore.

The `mcp_servers` field, which lists MCP servers that provide third-party capabilities, varies the most:

| SDK | Spelling of `mcp_servers` |
| --- | --- |
| Java, PHP | `mcpServers` |
| C# | `McpServers` |
| Go | `MCPServers` |

The C# and Go services therefore share most names but differ on this one, where Go capitalizes all three letters of MCP.